**One of my timed runs finished suspiciously fast. Could the answer have been cut off without me noticing?**

The loop in the Claude Cookbook's Python notebook "Multi-agent teams under latency pressure and budgets" guards against that. An agent reaches the finishing branch when the Messages API `stop_reason` is not `tool_use`, or when the response contains no `tool_use` blocks. A response that hit the output limit qualifies, so the loop labels it:

```python
if resp.stop_reason == "max_tokens":
    final = f"[{name} hit max_tokens; answer truncated] {final}"
```

Without that prefix, a cut-off answer would read as a fast run and skew a latency comparison. Check whether the final text starts with something like `[lead hit max_tokens; answer truncated]`. One exception to finishing: a helper that stops with `end_turn` and has unread messages handles them first and keeps going.